On Monday morning, a developer at a veterinary clinic network opens her laptop and cannot remember where Friday's test cases for her Claude-powered visit-note summarizer ended up, or what the app scored. She had pieced the check together by hand across three folders.

The claude-api skill's `/claude-api build-eval` workflow is designed to end without that confusion. It builds an eval, meaning a set of input examples, a way to run the app on each, and a way to grade each output. After the full baseline run, it hands over `.claude/hillclimb/<flow>/report.html` as the deliverable and closes with a summary of two things: where each artifact lives and what the baseline score was. She gets the locations of the pieces and the number that later changes will be compared against, while per-case detail stays in the report.